**Lab exercise: see your first Claude SDK spans in the terminal (PHP)**

Goal: run a PHP script in which the Anthropic PHP SDK reports its calls as OpenTelemetry spans, and read those spans on the console. A span is a record of one operation inside a trace.

**Step 1. Import six classes.** One comes from Anthropic, one from the OpenTelemetry API, and four from the OpenTelemetry SDK.

```php
use Anthropic\Client;
use OpenTelemetry\API\Trace\Propagation\TraceContextPropagator;
use OpenTelemetry\SDK\Sdk;
use OpenTelemetry\SDK\Trace\SpanExporter\ConsoleSpanExporterFactory;
use OpenTelemetry\SDK\Trace\SpanProcessor\SimpleSpanProcessor;
use OpenTelemetry\SDK\Trace\TracerProvider;
```

**Step 2. Build, register, then construct.** Type these statements in this sequence:

```php
$tracerProvider = new TracerProvider(
    new SimpleSpanProcessor((new ConsoleSpanExporterFactory())->create()),
);
Sdk::builder()
    ->setTracerProvider($tracerProvider)
    ->setPropagator(TraceContextPropagator::getInstance())
    ->buildAndRegisterGlobal();

$client = new Client();
```

This is the whole setup. The exporter made by `ConsoleSpanExporterFactory` is what sends every span to the console.

**Step 3. Add your Claude API calls below this block.**

**Questions to answer before moving on**

1. *Where must the first traced call sit?* After registration. The tracer provider needs to be registered before any call you want traced, so the script creates the `TracerProvider`, runs `buildAndRegisterGlobal()`, and only then creates the `Client`.

2. *Why is the `setPropagator(...)` line there?* A propagator carries trace context between services. When OpenTelemetry for PHP is assembled in code, as it is here, it does not register one by itself. The builder chain therefore supplies `TraceContextPropagator::getInstance()` by hand, and the line should stay even when it looks optional.

3. *Which import is easiest to get wrong?* `TraceContextPropagator` lives under `OpenTelemetry\API`, while `Sdk`, `TracerProvider`, the processor and the exporter factory live under `OpenTelemetry\SDK`.